The fsi-strip-profile skill in the investment-banking plugin of Anthropic's anthropics/financial-services repository fixes the geometry of the four quadrants on a strip profile's first page. A strip profile is a dense company profile slide set, and positions are given in inches on a 4:3 slide. Every quadrant is 4.7 inches wide. The left column begins at x=0.3 and the right column at x=5.0. The top two quadrants start at y=0.6 and are 3.0 inches tall, while the bottom two start at y=3.7 and are 3.5 inches tall.